**Q: Hi! I pay for Claude Max and mostly use it for Claude Code on my side projects. Since I'm paying and it's a developer tool, I figured I count as a commercial customer for privacy purposes. Do I?**

You don't: your setup falls under the consumer guidance. Anthropic's Privacy Center classifies Claude Free, Pro and Max as consumer products, and that includes the paid Pro and Max plans. When an account on one of those plans uses Claude Code, that usage comes under the consumer product guidance as well.

Commercial products are a separate group, with Claude for Work and the Anthropic API as examples. For privacy questions about Claude Code on your Max account, read Anthropic's guidance for consumer products.